Lena, a graduate student, linked Claude to her reference manager for thesis work. She also uses Claude to plan meals, and she wants the reference manager out of those chats without deleting the setup each time.

The link is a custom connector, which ties Claude to a remote MCP (Model Context Protocol) server. Once configured, connectors can be enabled or disabled for individual conversations. Lena clicks the "+" button on the lower left of the chat interface and then "Connectors." Her configured connectors appear there, each with a toggle. She turns the reference manager on in the thesis conversation and off in the meal-planning one. Because the toggles work per conversation, each chat has its own setting.